**Q: Teammates keep giving our MCP servers long, descriptive labels full of punctuation. Could that break Claude API requests?**

It can, depending on the model. The MCP connector (a beta Messages API feature for calling tools on remote Model Context Protocol servers) identifies each server by the `name` field in `mcp_servers`. With Claude Opus 5.6 and Claude Sonnet 5.6, the API inspects that name and answers with a 400 carrying the error code `mcp_server_name_invalid` in three cases: the name is empty, the name is too long, or it includes an unsupported character. The colon in `localhost:8080` is one such character.

Ask the team for short names built from ASCII letters, digits, hyphens and underscores only. `example-mcp` is a safe model to copy.